A team planning to create Claude Managed Agents webhook endpoints from a deployment script has no API call to put in that script, because programmatic endpoint management is not available yet. Someone has to register the endpoint in the Console instead. The same is true of where to look when the signing secret needs rotating: the page that registers endpoints also supports rotation. Its location in the Console is **Manage -> Webhooks**.